claude.ai/code is where a developer monitors the progress of a Claude Code cloud session, including one that works on a GitHub Enterprise Server (GHES) repository. Such a session, started for example with `claude --cloud` from a checkout of the repository, clones the code from the GHES instance and pushes its changes back to a branch. Cloud sessions on GHES are available for Team and Enterprise plans after an Owner connects the instance.